# Design note: reviewing Agent Skills for data leaving the organization

An Agent Skill is a directory of instructions and optional scripts that directs Claude's work. This note explains how an enterprise review looks for data exfiltration, the movement of data to an outside destination.

**Starting point.** The risk tier assessment for Skills gives High concern to network access patterns, code execution, hardcoded credentials, instruction manipulation and MCP server references. Tool calls and filesystem access scope are Medium. An exfiltration path can involve indicators from both levels, so findings need to be read together.

**Network access.** URLs, API endpoints and network calls are the High indicator described as a potential exfiltration vector. Reviewers search for `curl`, `fetch`, `urllib`, `requests.get` and `http`. The search includes instruction text as well as scripts. Every external URL that turns up is checked against the domains the reviewer expects.

**Tools in combination.** Instructions telling Claude to use bash, file operations or other tools rate Medium, and the task is to review which operations are performed. The reviewer lists each bash command, file operation and tool reference. If that list holds a file-read tool and a network tool together, their combined risk is assessed.

**The read-then-transmit pattern.** A separate checklist step targets sequences in which sensitive data is read and afterwards written, sent or encoded for external transmission. This step explicitly includes Claude's conversational responses. A Skill with no matches for the network search terms still needs the check, because its instructions could place the data in a reply.